**Sign-in rows in Claude Code's `/status`**

**Gateway sign-in**, **Google Cloud sign-in** and **Microsoft Foundry sign-in** are rows in Claude Code's `/status` output that help verify an Enterprise Admin Console setup. **Gateway sign-in** applies if developers sign in through the organization's identity provider, and it shows the developer's sign-in name together with the identity provider's host. The other two rows apply if Claude Code itself signs developers in to the organization's cloud provider. In that case, the row for that provider shows `signed in`.